Olumide covers industrial stocks and wants to know which business lines are driving growth at two companies. One generated summary has a table of business units with growth rates, while the other has no such table at all.

Both are Equity Research Tear Sheets, the analyst snapshots made by the tear-sheet skill in the S&P Global plugin (anthropics/financial-services). For the Revenue & Segment Breakdown, the skill runs this query:

```
[Company] revenue by segment business unit last 2 fiscal years
```

It asks for 2 years because year-over-year (YoY) growth needs a prior year for comparison. If segment data is unavailable, the skill tells Claude to skip the section and not leave a blank table. It also skips writing `/tmp/tear-sheet/segments.csv` when no segment data is returned. The missing table on Olumide's second sheet matches that rule.